While upgrading an expense-tracking app to the `anthropic` Python SDK 1.x, a developer prepares a search-and-replace for every `output_format=` in the codebase. Some calls pass a schema dictionary; others pass `Receipt`, a Pydantic model describing the extracted fields. A blanket rewrite would touch calls that are already correct.

The value decides. A type, meaning a Pydantic model or class, remains valid for the `parse()`, `stream()` and `tool_runner()` helpers and for the non-beta `messages.count_tokens()`. It is the only form of `output_format` those helpers still take. A dict literal such as `{"type": "json_schema", ...}` migrates to `output_config={"format": {...}}`.

```python
# Class name: keep
client.messages.parse(..., output_format=Receipt)

# Dict: migrated form
client.beta.messages.create(..., output_config={"format": {"type": "json_schema", "schema": Receipt.model_json_schema()}})
```

The developer reviews each match and edits only those holding a dict.